**Symlinked `.git` entries and new prompts on a self-hosted runner**

A repository with a symlinked `.git/objects` or `.git/index` entry caused failures on the Claude Code self-hosted runner after December 15, 2026. New approval requests also appeared on Windows, after a command prefix such as `timeout`, and for `git ls-remote`. All of this came from one breaking change in version 2.1.348, which applied to git reads performed without workspace trust.